**Building a model picker in C#: how do I loop over what `Models.List()` gives back?**

*My attempt, which the compiler rejects:*

```csharp
await foreach (var m in client.Models.List()) { Console.WriteLine(m); }
```

The return type is the obstacle. In the Anthropic C# SDK, `client.Models.List()` hands you a `Task<ModelListPage>`, and that task is not directly async-enumerable, so `await foreach` cannot run over it. Split the work into two steps: await the task to obtain the page, then use an ordinary `foreach` on its `Items`.

```csharp
var page = await client.Models.List();
foreach (var m in page.Items)
{
    Console.WriteLine(m);
}
```

One limit matters for a picker of Claude models: `Items` covers a single page. If you need all pages, loop with `await foreach (var m in page.Paginate())` instead.